Getting Claude Code to follow the same standards consistently is what skills are used for: you teach the standards one time and Claude Code keeps applying them. Claude Academy explains how to do this in a 1-hour course of 6 lessons, which is listed as "Introduction to agent skills".